Artboards with no Present button mean that Claude made a Claude Design prototype, not a deck. To correct this, stay in the same conversation and ask for slides or a deck, and Claude can convert the design. Presentations belong to a different artifact type called Claude Slides, covered in the tutorial Making slides and presentations with Claude.